# Questions About Pointing at Things in the claude-quickstarts browser-use-demo

**How can an action identify its target?**
The browser tool in the `browser-use-demo` of Anthropic's claude-quickstarts repository offers two ways: a `coordinate` or a `ref`. The demo's JavaScript utilities produce the `ref` identifiers, which name page elements reliably across screen sizes and replace brittle pixel coordinates.

**Which actions take either form?**
The mouse actions, which the demo shares with computer use (general desktop control), accept both. They are `left_click`, `right_click`, `middle_click`, `double_click`, `triple_click`, `hover`, `left_click_drag`, `left_mouse_down` and `left_mouse_up`. Tooltips and dropdowns are the use for `hover`, which moves the cursor without a click. A drag runs from start_coordinate to coordinate, and the down and up pair allows fine-grained mouse control.

**Why do coordinates need scaling?**
The browser viewport is fixed at 1920x1080, a 16:9 aspect ratio. According to the demo's README, Claude processes 16:9 screenshots at 1456x819 pixels; the compatible models listed there are claude-sonnet-4-5-20250929, claude-opus-4-5-20251101 and claude-haiku-4-5-20251001. The tool automatically converts coordinates from 1456x819 to 1920x1080, so clicks and interactions happen at the correct locations.

**Where is that conversion implemented?**
It is in `browser_use_demo/tools/coordinate_scaling.py`.

**What do the other shared, non-keyboard actions need?**
`scroll` requires a coordinate along with scroll_direction and scroll_amount. `zoom` requires a region, written x1, y1, x2, y2, and returns a zoomed screenshot of it. `screenshot` captures the current viewport, and `wait` requires a duration of 0 to 100 seconds.